**Pre-flight checklist for timed eval runs on a Claude-powered app**

Use this list before recording timings in an eval hill-climb (one change per round, re-scored on fixed cases) whose goal is lower latency. In that setting the latency optimization rules take precedence over the loop's usual ones.

**Acceptance criteria**
- [ ] The quality bar is the one the user set for the latency work. Treat it as "within noise of baseline" only if the user set none.
- [ ] The tasks that the latency work set aside are still set aside.
- [ ] The latency work's final re-run is on the schedule.

**Run conditions**
- [ ] Concurrency is pinned to one fixed value and is not pushed to its maximum.
- [ ] One measuring client and one path are used for all timed runs.
- [ ] Configurations are interleaved with one another.
- [ ] The configuration you plan to keep gets three full passes, and so does the baseline you compare it with.

**Recorded values**
- [ ] The wait being measured has been settled, and each row's `latency_s` holds the task's value on it.
- [ ] For time to finish, `latency_s` spans the entire task in seconds.
- [ ] For a first-token metric, `latency_s` is taken from the first call.

**Reporting**
- [ ] A difference that does not clear the noise rules above (interleaving, three passes each, fixed client and path) is not presented as a gain.
- [ ] An inconclusive comparison is written down as "can't tell".